"More demos under a $50 cost-per-lead" is the sample objective that one Claude marketplace listing uses to show how its paid search plugin is operated. Campaigns are created in conversation, not in dashboards. The listing claims that such a goal becomes well-structured search campaigns and that the work continues once they have launched. The plugin making this claim is Adspirer Search Ads.